`anthropic_beta_workspaces` is a data source in the Anthropic Terraform provider, which is in public beta and is installed from the source address `anthropics/anthropic`. It lists Workspaces and returns them in `items`, a read-only attributes list. The data source takes six arguments: `betas`, `ids`, `include_archived`, `include_default`, `max_items` and `user_profile_ids`. None of them is required, so a block with no arguments is complete:

```hcl
data "anthropic_beta_workspaces" "all" {}
```